`response.result().succeeded()` holds the model's reply when a request in a Claude Message Batches API batch was successful. In the Anthropic Java SDK, `response` is one `MessageBatchIndividualResponse`, and `ifPresent` runs the lambda only for a success. Inside it, `ok.message().content()` lists the reply's content blocks. Each block offers `text()`, checked with `ifPresent` as well, and `text.text()` yields the words of a text block.

```java
response.result().succeeded().ifPresent(ok ->
    ok.message().content().forEach(block ->
        block.text().ifPresent(text -> System.out.println(text.text()))));
```